**Q: A coworker told me the Shopify AI Toolkit plugin is just a docs search tool for developers. Is that right?**

No, documentation search is only one of the areas it handles. The 18 skills in Shopify AI Toolkit, Shopify's plugin in the claude.com marketplace, also cover API schema access, validation of GraphQL and Liquid code, Hydrogen storefronts, Polaris UI extensions, and store management via CLI (command-line interface). Your coworker is also off about the audience: the plugin includes onboarding guidance for both developers and merchants, so part of it addresses merchants as well as developers.